**Isn't `hillclimb` just for raising eval scores? A colleague suggested it for our Sonnet 5.5 thinking drops.**

Your colleague is right, provided the project has an eval. On Sonnet 5.5, preserved thinking means that edits to earlier turns cause later `thinking` blocks to be lost or requests to fail. Once an eval exists, the fixing step (Step 3) of `/claude-api preserved-thinking-migration` runs as a hill-climb, and the `hillclimb` subcommand is the loop to use.

The metric is the drop count. Every round makes exactly one change, measures it, and then keeps or reverts it. If you suspect both a re-rendered system prompt and client-side truncation, they go in separate rounds.